**Where to learn how to make a plugin agent dispatch reliably**

Getting a Claude Code plugin agent dispatched at the right moment depends on its trigger descriptions, the wording in the agent file that says when it applies. Anthropic's guidance on writing that wording is found in the anthropics/claude-plugins-official repository on GitHub, inside the plugin-dev plugin. That plugin's agent-development skill keeps the guide among its references under the filename `triggering-examples.md` and the heading "Agent Triggering: Best Practices".